**Automating organization management on Claude Platform**

*I was told that inviting people and managing keys for our Claude Platform organization means either the Console or hand-written curl calls. Still true?*

That picture is too narrow. The Admin API is Claude Platform's API for organization management, and it handles members, invites and keys. You can use it through the SDKs and through the CLI, so hand-written curl calls aren't required for those tasks. One neighboring feature is curl-only: the legacy `usage_report` and `cost_report` endpoints are not in the SDKs. For member, invite and key management, though, pick the SDK or the CLI as you prefer. The Admin API guide on platform.claude.com covers authentication, and the Admin API reference covers endpoint parameters, responses and pagination.